**Q: I gave Claude the wrong instruction in Slack and it's already running with it. Best way to fix that: edit, delete, or something else?**

Post a new reply in the thread stating the change. Claude Tag responds to replies, which makes a reply the way to correct course and also the way to walk back a message Claude has already read. The other two options fall short. An edit reaches Claude only as a note showing the old and new text, and a deleted reply doesn't reach it at all, so Claude keeps the version it read. A reply such as "use last week's vendor quotes instead of this week's" gets folded into the work in progress.